To see an organization webhook endpoint's `name`, `url`, `state` and `enabled_events`, read the body of a successful call to `GET /v1/organizations/webhooks/{webhook_endpoint_id}` on the Claude API. The example 200 body also holds `id`, `description`, `disabled_reason`, `created_at` and `updated_at`. That body is a `BetaOrganizationWebhookEndpoint` object, the return type of the beta operation Get Organization Webhook Endpoint, which requires the header `anthropic-beta: webhooks-2026-10-07`.